Personal research and drafting, where you are the only one who sees the work, is the job Cowork is best at. It happens in claude.ai chat, and Claude reaches your systems through the personal OAuth connectors you hold. Choose Claude Tag instead when a team should see and steer the task in Slack, and choose Claude Code when the task is hands-on coding in your own checkout.